`size_bytes`, `download_id`, `url`, `path` and `error` each have format rules in the download entries of the Claude API's browser use tool (`browser_toolset_20260801`). `size_bytes` is an integer of zero or more. `download_id` can't be empty. The four string fields are capped at 4,096 characters apiece and exclude control characters as well as Unicode line or paragraph separators. An entry in `state_changes` also holds only the fields declared for its `type`; `error`, for instance, belongs to `download_failed` alone.